**A plugin that read the wrong teammate field**

Kenji wrote a Claude Code plugin that reads a teammate's address from Agent results. After an update, the field he reads holds a different value, and his hook for idle teammates fires less often.

Claude Code 2.1.290 explains both. An in-process teammate's `agent_id` in Agent results is now its agent ID, while its `name@team` address stays in `teammate_id`. Kenji should read `teammate_id` for the address and `agent_id` for the ID. In the same release, TeammateIdle hooks stopped firing from a teammate's subagents or forks.

The release before it, 2.1.289, had added three things for this kind of plugin: `agent.spawn` for teammates, one agent id across plugin hook events, and idle and waiting states in `$.agent.list()`.